Work finished before a batch is stopped is not necessarily lost. Suppose a developer cancels a large evaluation run on the Claude API partway through. Once the batch's status reaches `ended`, its results may include output for the requests that had already been processed at the time of cancellation. Such partial results are a possible outcome of canceling a batch in the Message Batches API, so a canceled batch should not be assumed to be empty.